A release manager is about to approve a new build of an Android app for live cooking classes. The video code was written months ago from notes and examples, and she asks whether the method and class names in it are still the right ones.

The Video SDK Android runbook in the partner-built Zoom plugin (Anthropic's `anthropics/knowledge-work-plugins` repository) warns about this: Zoom SDK and API names can drift by version. It says to validate current names against the docs or raw docs before release.

The runbook lists where to check. The official docs are:

- https://developers.zoom.us/docs/video-sdk/android/
- https://marketplacefront.zoom.us/sdk/custom/android/index.html

The raw docs in the repo are:

- `tools/zoom-crawler/raw-docs/developers.zoom.us/docs/video-sdk/android/`
- `tools/zoom-crawler/raw-docs/marketplacefront.zoom.us/sdk/video-sdk/android/`

She can ask the developers to compare the names in their code with these references before she signs off on the release.